A developer at a federal agency wants to call Claude from an application her team is writing, and she needs to know which clouds offer it with government authorization.

For government use, the Claude API is available on AWS GovCloud and on Google Cloud, with authorizations up to FedRAMP High. On AWS, she would use Amazon Bedrock in AWS GovCloud. On Google Cloud, she would use Vertex with Assured Workloads. Anthropic lists both routes at FedRAMP High.

Two cautions apply. Anthropic says the Claude API that it offers directly, including Claude Platform on AWS, is not FedRAMP authorized today, so Bedrock or Vertex is the choice when a FedRAMP environment is needed. In AWS GovCloud, AWS also authorizes each model separately, so she should check the AWS list of services in scope for FedRAMP.